A university's systems administrator notices that three lecturers are waiting on a connector that the organization already has. He hesitates to approve them from his script, worried that he will end up with two copies to maintain, and starts writing a lookup to guard against it.

That guard is unnecessary. Approve Connector Request, `POST /v1/organizations/connector_requests/{directory_connector_id}/approve` in the Claude Admin API, normally enables a directory connector and approves the members waiting on it. When the organization already has a Connector for that listing, the call creates nothing and approves the waiting members against the existing Connector. He can send the same request either way.

The call needs an Admin API key with `write:connector_requests` and the header `anthropic-beta: ce-connectors-2026-09-16`. The Connectors API is in beta, for Claude Enterprise organizations only, excluding Claude Platform (Claude Console) organizations and those with HIPAA readiness enabled.